Claude Opus 4.6 and Claude Sonnet 4.6 use a tool use system prompt (added automatically by the API, assuming at least one tool) of 497 tokens with `tool_choice` `auto` or `none`, and 589 with `any` or `tool`. Claude Opus 4.5, Sonnet 4.5 and Haiku 4.5 use 496 and 588. Claude Opus 4.1, Opus 4 and Sonnet 4 use 313 and 315. Some are retired with exceptions: Sonnet 4.5 remains on Amazon Bedrock (bedrock-runtime), Opus 4 and Sonnet 4 on Claude Models on Google Cloud (Google managed), and Opus 4.1 there and on Bedrock.